A team that mixes humans and AI agents stays healthy when each member's role is clear, the shared goal is put in writing as a north star, gradual release is practiced, and information access is set up correctly. These four ideas together are the principles of healthy human-agent teams, and they are taught in "Building Effective Human-Agent Teams," a course on Claude Academy.